The administrator of a podcast transcription service wants to inspect her organization's keyless workload access from a terminal. Her shell startup file exports a Claude API key for everyday testing.

Workload Identity Federation (WIF) endpoints of the Claude Admin API need an OAuth token with the `org:admin` scope. With the latest version of the `ant` CLI, an admin gets one like this:

```bash
ant profile list
unset ANTHROPIC_API_KEY
ant auth login --profile admin --admin
export ANTHROPIC_AUTH_TOKEN=$(ant auth print-credentials \
  --profile admin --access-token)
```

The first command marks the active profile with an asterisk, which she notes so that she can switch back later. The `unset` line matters in her case: as long as `ANTHROPIC_API_KEY` is set, the SDK and the CLI use the key and not the token. She makes her requests from the same shell in which she signed in.